**My scoring script reads token probabilities, so it sends `logprobs` and `top_logprobs`. Claude accepted the request through the OpenAI SDK, so they work, right?**

Acceptance doesn't mean support here. Claude's OpenAI SDK compatibility layer ignores both fields, and `logprobs` in the response is always empty. They belong to a longer group of ignored request fields:

- `logprobs`, `top_logprobs`, `logit_bias`
- `presence_penalty`, `frequency_penalty`, `seed`
- `metadata`, `store`, `user`, `service_tier`
- `audio`, `modalities`, `prediction`
- `reasoning_effort`

Sending any of them changes nothing about how the request is handled, so a script that relies on one needs another approach. Don't assume every unsupported setting is this quiet: an `n` other than 1, for instance, returns a 400 error.